**Worked example: retrieving test output from a long Claude Code session**

Priya is refactoring a parser with the Claude Code CLI in fullscreen rendering, which is a research preview. She runs `/diff`, and a panel opens beside the conversation where she watches the changes accumulate as Claude works. She also has `/focus` on from yesterday, since that setting persists across sessions. It limits the view to her last prompt, a one-line tool-call summary with edit diffstats, and the final response. She runs `/focus` again to turn it off.

She needs a stack trace from earlier. `Cmd+f` finds nothing, because the conversation lives in the alternate screen buffer and not in native scrollback. tmux search has the same limit.

She presses `Ctrl+o` to toggle into transcript mode and navigates as in `less`. `g` jumps to the top (`G` goes to the bottom, and `Home`/`End` do the same). `}` advances to the next prompt and `{` goes back one. For finer movement she has `j`/`k` or the arrows by line, `Ctrl+u`/`Ctrl+d` by half page, and `Ctrl+b`/`Ctrl+f` or `Space`/`b` by full page.

Next she presses `[`. After a brief pause, which long sessions can cause, the whole conversation sits in native scrollback with all tool output expanded, and `Cmd+f` finds the trace. Pressing `q` (or `Esc`) returns her to fullscreen rendering, and her next `Ctrl+o` will start fresh.

Later the display looks garbled, so she presses `Ctrl+L` to redraw it without losing anything. From v2.1.260 until v2.1.280, that key cleared the screen, and before v2.1.238 two presses within two seconds ran `/clear`.